Only one Haiku model, `claude-haiku-5-5`, may advise a Claude Haiku 4.5 executor (the model doing the work); a second Haiku 4.5 is not accepted, and an invalid pair returns `400 invalid_request_error`. The other sixteen valid choices are `claude-sonnet-4-6`, `claude-sonnet-5`, `claude-sonnet-5-5`, `claude-sonnet-5-6`, `claude-opus-4-6`, `claude-opus-4-7`, `claude-opus-4-8`, `claude-opus-5`, `claude-opus-5-5`, `claude-opus-5-6`, `claude-fable-5`, `claude-fable-5-1`, `claude-fable-5-2`, `claude-mythos-5`, `claude-mythos-5-1` and `claude-mythos-5-2`. The chosen ID goes in the `model` field inside the tool definition of Claude Platform's advisor tool, a beta feature through which an executor gets strategic guidance from a more capable model.